**Q: How do I bring up an extra tunnel client beside the running one in Docker Compose, so the new connect token gets used before the old client goes away? (MCP tunnel, Claude Enterprise.)**

A: After the new token is stored in `data/connect-token`, run three commands in the deployment directory, in the same shell as the other steps:

```bash
OLD=$(docker compose ps -aq tunnel-client)
docker compose up -d --no-deps --no-recreate --scale tunnel-client=2 tunnel-client
NEW=$(docker compose ps -aq tunnel-client | grep -v "$OLD")
```

The first line saves the existing client's container ID in `OLD`. The second scales `tunnel-client` to two, and the added client reads the new token. The third saves the added client's ID in `NEW`. The tunnel must be below its tunnel client limit.